# Code review: rendering model output on a custom hillclimb page (JavaScript)

This review concerns a script that generates an extra page beside `report.html` in the `claude-api` skill's hillclimb workflow, where application variants are graded round by round. The submitted template was:

```js
const page = `
<td title="${id}">${caseText}</td>
<div>${modelHtml}</div>
<div>${modelSvg}</div>
<script>
  const data = ${JSON.stringify(data)};
  document.getElementById("out").innerHTML = data.output;
</script>`;
```

**Raw interpolation.** Anything loaded from disk counts as data and must never act as markup or instructions. That covers ids, tags, case text, transcripts, model output, `change.md` and diffs. One escape function should handle every value, in attributes as well as text, following `build-report-lite.mjs`.

**Model-written HTML.** It belongs only in an `<iframe>` with a `sandbox` attribute that contains no `allow-` flags. The HTML goes in `srcdoc`, escaped like any attribute value.

**Model-written SVG.** Inline `<svg>` markup is not acceptable here. Display it through an `<img>` only.

**Embedded JSON.** Inside a `<script>` block, each `<` must be written as `\u003c`. The values are then rendered with `textContent`, and `innerHTML` is never used for them.

A revision addressing all four comments:

```js
const esc = (v) => String(v)
  .replace(/&/g, "&amp;").replace(/</g, "&lt;").replace(/>/g, "&gt;")
  .replace(/"/g, "&quot;").replace(/'/g, "&#39;");
const json = JSON.stringify(data).replace(/</g, "\\u003c");
const svgUri = "data:image/svg+xml;base64," +
  Buffer.from(modelSvg).toString("base64");

const page = `
<td title="${esc(id)}">${esc(caseText)}</td>
<iframe sandbox="" srcdoc="${esc(modelHtml)}"></iframe>
<img src="${esc(svgUri)}">
<script>
  const data = ${json};
  document.getElementById("out").textContent = data.output;
</script>`;
```

The empty `sandbox` value satisfies the rule against `allow-` flags, and the doubled backslash makes the generator emit the literal sequence `\u003c`.